**Q: It's our infrastructure, so I was going to export a different API base URL in the wrapper and send inference to another provider. Will that work?**

It won't, and you shouldn't override that variable. In Claude Code self-hosted environments (public beta on Team and Enterprise plans), `ANTHROPIC_BASE_URL` is the API base URL the child Claude Code process uses. The control plane delivers it per session, and it's normally `https://api.anthropic.com`. The session's inference credential is an OAuth token issued by Anthropic, and other providers don't accept it. Have your wrapper script leave `ANTHROPIC_BASE_URL` exactly as the runner set it.